Claude for Teachers can include a draft of tomorrow's lesson plan in a scheduled daily coaching routine. The draft comes with supports for English language learners already built into it. Because the routine runs on its schedule, Claude does this work while the teacher is elsewhere; in the "Every Day at Four" example, it happens at four on school days as the teacher drives home.